**`retrieve` needs nothing but the project ID**

`client.beta.organization.apps.projects.tags.retrieve` takes one argument in the Python SDK, the ID of a claude.ai project. It returns a `project_tags` object in the same form that an update returns, and `tags` is `{}` for a project without labels. Call it ahead of a change to see the current project tags, or afterward as confirmation. It's part of the beta Admin API for Claude Enterprise organizations.

```python
import anthropic

client = anthropic.Anthropic()

project_tags = client.beta.organization.apps.projects.tags.retrieve(
    "claude_proj_01KGp4eZNug9ri4kE35RSppq"
)
print(project_tags.tags)
```